**`strict_mode` in the Configuration-Driven Hooks example**

`strict_mode` is the variable that gates the example configuration-driven Claude Code hook in the plugin-dev hook-development reference. It is loaded from the `strictMode` key of a JSON configuration file. Unless it equals `"true"`, the script skips all checks with `exit 0`. In strict mode the script reads the hook input, measures the length of `.tool_input.content` with jq, and compares the result with `max_file_size`, the configured maximum.

```bash
if [ "$strict_mode" != "true" ]; then
  exit 0
fi

input=$(cat)
file_size=$(echo "$input" | jq -r '.tool_input.content | length')

if [ "$file_size" -gt "$max_file_size" ]; then
  echo '{"decision": "deny", "reason": "File exceeds configured size limit"}' >&2
  exit 2
fi
```